**How each beta header lets a `tool_addition` specify its tool**

`mid-conversation-tool-changes-2026-07-01` and `inline-tools-2026-09-15` each enable mid-conversation tool changes, the Claude API beta for adding and removing tools between turns (Claude Sonnet 5 is not supported). With `mid-conversation-tool-changes-2026-07-01`, an added tool is given by reference only, meaning by the name of a tool already declared in `tools[]`. With `inline-tools-2026-09-15`, it is given by reference or by value, meaning that the `tool_addition` block holds the full definition; during the beta, the computer use and browser use tools cannot be defined that way. Bedrock Mantle and Vertex offer just `mid-conversation-tool-changes-2026-07-01`.